**We're on Claude Team. Where's the setting to share a skill with a whole group?**

A Team plan doesn't have that setting. The toggle for sharing skills with groups exists only on Claude Enterprise plans. Even on Enterprise it is off by default, so an owner has to turn it on in Organization settings > Skills before it takes effect.

Team organizations do have the separate Skill sharing toggle, which lets individuals share skills (custom knowledge and workflows for Claude) with colleagues. That one is on by default for Team plans, except in organizations with HIPAA readiness or other regulated configurations, where an admin has to enable it.